# How to check a draft from the sector-overview skill

Use these checks on a report produced with the `sector-overview` skill, part of the market-researcher agent plugin in Anthropic's anthropics/financial-services repository. Each one comes from what the skill specifies.

1. **Confirm the files.** There should be a Word document or PowerPoint, plus an Excel appendix with detailed company data.
2. **Confirm the contents.** Look for market overview and sizing, a competitive landscape map, a company comparison table, a valuation summary, and charts of market growth, share trends and valuation history. The skill calls charts essential and names a market size waterfall, a competitive positioning matrix and a valuation scatter plot.
3. **Test the sizing.** The total addressable market (TAM) needs a source. History should appear as a 5-year CAGR (compound annual growth rate), the forecast growth rate should show its key assumptions, and segments should cover product, geography, end market and customer type.
4. **Test the sourcing.** Every market size figure should cite a research firm or methodology, and TAM hype should be separated from the realistic addressable market.
5. **Check the date.** Sector overviews age fast, so the date should be noted and possibly stale data flagged.
6. **Inspect the company table.** It covers the top 5-10 players under these headings:

| Company | Revenue | Growth | EBITDA Margin | Market Share | Key Differentiator |
|---|---|---|---|---|---|

7. **Read each profile.** Expect a business description of 2-3 sentences, strategic positioning and moat, recent developments in earnings, M&A or product launches, and a valuation snapshot giving P/E, EV/EBITDA and EV/Revenue (price-to-earnings and two enterprise-value multiples).